**Optional header fields of the variant manifest**

Four header fields in the claude-for-manufacturing variant manifest are optional. `base_model` is an object, or null for a hand-authored manifest. `cad_backend` is an enum whose values are `fusion` and `none`, or it is null. `parametric_check` is an object or null. `generated_at` is a timestamp with zone, or null. The manifest is the contract between the plugin's `design-space-explore` and `trade-study-report` skills.

```yaml
cad_backend: fusion
generated_at: 2026-09-08T10:22:00-04:00
```